After adding Anthropic's Data Analyst plugin from the knowledge-work-plugins repository, a school district's enrollment planner wonders which of his questions its statistics guidance is meant for. He has attendance figures that look uneven across schools, one odd spike in October, and a hunch that commute distance and absences move together. The description of the statistical-analysis skill answers him. It reads: "Use when analyzing distributions, testing for significance, detecting anomalies, computing correlations, or interpreting statistical results." His uneven attendance is a distribution question, the October spike is an anomaly to detect, and the link between commute and absences is a correlation to compute. Asking whether a gap between two schools is more than chance counts as testing for significance, and making sense of a finished report counts as interpreting statistical results.